**Q: I've spent a lot of time tuning text prompts for Claude. Does any of that carry over to images, or is vision accuracy fixed?**

All of it carries over. The prompt engineering techniques that work for text apply equally to Claude's vision capabilities, and they can dramatically increase accuracy on visual tasks. Three are worth using:

- **Guidelines:** tell Claude how to approach the image.
- **Analysis steps:** lay out the procedure Claude should follow, such as numbering each object and then verifying the count by a second method.
- **One-shot or multi-shot examples:** provide one example, or several, with the correct analysis before the image you care about.

When results on an image task disappoint, revise the prompt that travels with the image using these methods.